**Changing Claude's role, tone, and format in Claude Code**

To alter how Claude presents itself and formats replies in Claude Code, choose a saved set of instructions called an output style. Explanatory and Learning are among the built-in ones, and you can write a custom style too. Without a choice, the default style applies. Put the style's name as a string in any of the four settings files (user, project, local, or managed) under the key `outputStyle`.